**Q: I saved a Salesforce marketplace entry in our Claude Desktop configuration some time ago, using the preset. It says `claude-prod`. That's still the right value, isn't it?**

That value is out of date. In Claude Desktop v19.28495.1 (2026-12-15), the Salesforce marketplace preset for third-party (3P) deployments changed to Salesforce's generally available plugin. An entry that you saved earlier needs an edit from you: open it and change `claude-prod` to `claude-prod-ga`.

```text
Before: claude-prod
After:  claude-prod-ga
```

The only difference between the two strings is the `-ga` suffix. Check every saved copy of the Salesforce entry in your 3P configuration for the older value.